Staff at a translation agency are waiting for word that they can use the glossary server from Claude Enterprise again. The developer has finished routing its traffic through the office proxy and has read the logs, but nothing has been requested from the server since the change.

That remaining request is part of the procedure. The server sits behind an MCP tunnel, and verification after a forward proxy setup begins with the log of the tunnel client, the component that connects to Anthropic. There, `relay authenticated` lines show that Anthropic accepted the connect token. They must list the route names, with no `at capacity` line present, and on Helm each pod must also show `2/2` under `READY`. The step after that is to test the tunnel with a tool call, which at the agency means calling one of the glossary server's tools before the announcement goes out.